Teamwork Graph CLI, Atlassian's plugin in the Claude marketplace, connects Claude Code to a range of Atlassian products. According to its listing, these connections include Jira issues, Confluence pages, Bitbucket PRs (pull requests), Jira Service Management, Trello, Loom and Goals. The listing puts the count at "15+ Atlassian products".